A front-end lead wants one Claude Code plugin to check files harshly in a production repository and loosely in a prototype. The plugin-settings skill from plugin-dev offers the "Configuration-Driven Behavior" pattern for this. Each project gets its own `.claude/my-plugin.local.md`, whose YAML frontmatter carries the choice; the sample file has `validation_level: strict`, `max_file_size: 1000000`, `allowed_extensions: [".js", ".ts", ".tsx"]` and `enable_logging: true`. A hook or command reads the level from `$FRONTMATTER`, the text extracted from between the file's `---` markers, and branches on it with `case`:

```bash
LEVEL=$(echo "$FRONTMATTER" | grep '^validation_level:' | sed 's/validation_level: *//')

case "$LEVEL" in
  strict)
    # Apply strict validation
    ;;
  standard)
    # Apply standard validation
    ;;
  lenient)
    # Apply lenient validation
    ;;
esac
```

Setting `validation_level: lenient` in the prototype's file selects the third branch there.